To let a customer such as Acme pay for its Claude usage, a developer needs something in the developer's own Claude organization that represents Acme. Acme, for its part, has a separate Claude organization that will be charged. Linking joins the two with a connection. In Linked billing, the beta feature of Claude Platform OAuth behind this flow, the developer-side record standing for Acme is called a user profile.